Does the choice of platform block a move away from a custom agent loop? Not on Claude Models on Google Cloud (Anthropic managed), Claude Platform on AWS, the Claude API or Amazon Bedrock. The last of these needs extra care, because the standard migration instructions hold only in part on Bedrock and its own guidance comes first. On all four platforms, the managed replacement for the loop is a beta offering called Claude Managed Agents.